Task budgets, a beta feature of the Claude API, start fresh whenever a user message arrives with no tool results, because such a message opens a new agentic turn. A common case is a follow-up sent after Claude has ended its turn, for example because the budget ran out:

```json
{ "role": "user", "content": "Continue." }
```

One caveat applies today: the countdown still counts the history of earlier turns for as long as that history remains in the context.